Priya runs her coding sessions on her company's own build machines instead of her laptop, and she wants the same fast mode there that a colleague switches on locally. Claude Code covers this case in Claude Code Remote sessions. Version 2.1.271, released on September 14, 2026, added fast mode to these sessions on both cloud runners and self-hosted runners.

The release gave two ways for it to take effect. The host's fast-mode setting applies to the session, or Priya can type this command inside the session:

```
/fast
```

Either route works only where her organization allows fast mode. If it is not allowed, neither the host setting nor the command turns it on. To check her installed Claude Code version, she can run `claude --version`.